**`all upstreams failed (N attempted)` in the Claude apps gateway**

`all upstreams failed (N attempted)` is the Claude apps gateway's own `502`, its last resort when every upstream (model provider) it tried failed in a way that triggers failover. N counts `upstreams` entries, skipped ones included, minus any whose `groups` list excludes the developer. Before using it, the gateway returns the first of these that applies: the last `429`, the last `401` or `403`, the last `404`, the last `501`. A status that doesn't trigger failover goes to the developer as that upstream's response, with its status code kept.